Before projecting a company's cash flows, Claude reviews 3-5 years of its history under five headings: revenue growth (CAGR and what drove it), margin progression (gross, EBIT and FCF margins), capital intensity (D&A and CapEx relative to revenue), working capital efficiency (net working capital changes as a share of revenue growth), and return metrics (trends in return on invested capital and return on equity). The results go into summary tables of last-twelve-months (LTM) figures such as revenue, gross margin and FCF margin. This is step 2 of dcf-model, the discounted cash flow skill in the anthropics/financial-services model-builder plugin.